**Choosing an MCP pattern by what a plugin needs to do**

A workflow that spans several services calls for multiple Model Context Protocol (MCP) servers in one configuration, the Multi-Server Plugin pattern:

```json
{
  "github": {
    "type": "sse",
    "url": "https://mcp.github.com/sse"
  },
  "jira": {
    "type": "sse",
    "url": "https://mcp.jira.com/sse"
  }
}
```

Multi-step MCP work that runs with no user interaction fits the Autonomous Agent pattern. Validation or preprocessing ahead of an MCP call fits the Simple Tool Wrapper, where a command interacts with the user. All three patterns for Claude Code plugins come from plugin-dev's mcp-integration skill.